**I'd like to handle Claude Code managed settings from our PHP admin tooling. What's the minimum SDK version, and did anything follow right after it?**

You need version 1.11.0 of the Anthropic PHP SDK (anthropic-sdk-php) or later. Released on 2026-11-19, it added Claude Code managed settings to the Admin API. It also added the `sandbox_egress_restricted` error to the Admin API's plugin methods, so account for that error if your tooling manages plugins too. The next release, 1.12.0, followed a day later on 2026-11-20 with a single feature, the `image_dimensions_too_large` error code. Moving straight to 1.12.0 or beyond gives you all three additions.